**Q: How should image versions be referenced in an MCP tunnel deployment for Claude Platform? Short answer is fine.**

Pin them by SHA-256 digest. That is the recommended way to reference container images in the tunnel stack, whether you deploy it with Helm or Docker Compose.

Pinning comes paired with a second habit: keep the images updated. Track new releases of the tunnel's proxy, and move your pinned digest forward when you adopt one. The hardening advice for MCP tunnels, a research preview on Claude Platform, asks for both together, so a stack that is pinned and then never revisited meets only half of it, and so does one that is updated without digests.